**Goals, examples and formats in iterative conversations**

In Claude.ai conversations without iteration, users clarified their goal 30.9% of the time, provided examples 21.8% of the time and specified a format 16.1% of the time. Conversations in which users refined their work across exchanges showed higher rates: 54.5%, 44.4% and 32.4%. The gaps were 23.6, 22.6 and 16.3 percentage points. Anthropic reported this comparison under iteration and refinement in the AI Fluency Index, published in February 2026.